The requirements document for a recipe app's next release promises "suggested" meals and a "personalized" home screen. Ines, the company's counsel, suspects a model sits behind these features, although the document never says so.

The launch-review skill in the product-legal plugin of Anthropic's claude-for-legal repository includes an AI detection check that runs before the walk through the review framework. It tells Claude to check whether the launch uses AI in any form: a third-party model, an internally built model, an AI-powered vendor feature, automated scoring or classification, generative content, recommendations or predictions. Claude is to look for these even if the PRD, the product requirements document, doesn't label them "AI". The skill names five words as tells: "intelligent", "automated", "personalized", "generated" and "suggested". Two of them appear in the document on Ines's desk.